To find which rate-limit entry covers a particular model in your Claude API organization, there is no need to scan the whole list. Supply the model's full name or an alias, and the beta endpoint `GET /v1/organizations/rate_limits` returns just the one entry that contains it. Code should handle a 404, which signals that the model is unknown or has no rate limits for this organization. The filter is the optional `model` query parameter, filled here from `MODEL_ALIAS`.

```bash
curl "https://api.anthropic.com/v1/organizations/rate_limits?model=$MODEL_ALIAS" \
    -H 'anthropic-version: 2026-10-21' \
    -H "Authorization: Bearer $ANTHROPIC_API_KEY"
```